After pasting an API key into Claude Code by accident, Tobias wrote a script that rejects any prompt resembling a key. He now assumes that a rejected prompt vanishes and that the key is never written anywhere on his laptop.

That assumption is wrong. His script is a `UserPromptSubmit` hook, a handler that Claude Code runs when a prompt is submitted and before Claude processes it. It can reject the prompt, but a blocking hook isn't a way to keep a secret off disk. The blocked text can still appear in local files such as the session transcript and the prompt history.

Setting `"suppressOriginalPrompt": true` in the hook's `hookSpecificOutput` doesn't change this either, since it only keeps the prompt out of the block message shown on screen. To deal with the copies on disk, Tobias has to limit or remove those local files as a separate step.